For months, a front-end developer named Tomás had let Claude run his production build without confirmation. His permission settings held a rule for commands that begin by setting an environment variable. After an app update, Code sessions in Claude Desktop started asking him to approve those same commands, although he had not touched the rule.

The rule in question was a shell allow rule, a pattern that lets matching commands run without approval:

```
Bash(NODE_ENV*)
```

Claude Desktop v5.11492.5 (2026-11-13) changed some shell allow rules that name a variable, this one included, so that they stopped matching. Commands that such a rule used to cover ask for approval instead. The change affected some rules of this kind, not every rule that names a variable. Tomás's settings are not broken: the prompt is the intended result, and he answers it when it appears.